Being optional saves a one-value property from becoming a constant in Claude API C# SDK v13 (API version `2026-10-21`). That is why `BetaManagedAgentsGlobToolConfigParams.Type` still has an enum. Two enums of optional beta properties do need an edit, since they were renamed. Code that referred to `BetaManagedAgentsBashToolConfigParamsType` in v12 should refer to `Anthropic.Models.Beta.Agents.Type`, and code that referred to `BetaPackagesType` should refer to `Anthropic.Models.Beta.Environments.Type`.